**Q: Our support widget has very little room for text. A teammate suggests running Claude Opus 5 at `low` effort so the replies fit. Will that do it?**

Not dependably. On Claude Opus 5, the effort parameter sets how much the model thinks, and it doesn't set how much text the user ends up reading. Moving to `low` can reduce thinking volume, but the visible reply may come back just as long as before. Choose `low` or `medium` when you want lower token cost and faster responses and your evals show quality holds. For replies that fit the widget, ask for brevity explicitly in the prompt. A short conciseness instruction is effective.